Every log extends the empty log, so there is nothing to prove when your starting point contains no entries. A verifier of the beta Access Transparency transparency log normally fetches a consistency proof from the Compliance API to show that the newest signed checkpoint extends the one it saved. It can skip that step and take the newest checkpoint as is in one special case: a held checkpoint whose tree size is 0.